A key's signature line on a checkpoint of the Access Transparency transparency log (beta, Compliance API) is identified by two tests. The line must be named for your organization's origin, `axt.anthropic.com/<organization UUID>`, and its first 4 decoded bytes must equal the key's `key_hash`. Those 4 bytes only select the line. The decoded bytes that remain after them are the part you verify, using the same key's `public_key`.